Sofia, a data analyst, notices that the "last changed" time on her agent's memory container hasn't moved in weeks, although the agent has been saving notes there every day. She suspects something is broken.

The timestamp is behaving as defined. On the `anthropic_beta_memory_store` resource in the Anthropic Terraform provider, `created_at` and `updated_at` are read-only RFC 3339 timestamps. `created_at` records when the memory store was created, and `updated_at` records when the store was last changed.

Only certain changes count. `updated_at` moves when the store's `name`, `description` or `metadata` changes, and also when the store is archived. Changes to the store's memories don't update it, so the value tells Sofia nothing about how recently the agent wrote a memory.